**Q: Regulatory Legal plugin for Claude: what's in it?**

The Regulatory Legal plugin includes six skills and one scheduled agent. The skills are:

- `cold-start-interview`, which builds the watchlist, indexes the policy library and learns the materiality threshold
- `comments`, which reviews open comment periods and tracks deadlines
- `customize`, which changes one part of the regulatory practice profile
- `gap-surfacer`, the shared framework behind gap and comment tracking
- `gaps`, the tracker of what is flagged and not yet closed
- `matter-workspace`, which manages workspaces for separate matters

The seventh component, `reg-change-monitor`, is the scheduled agent. It checks regulatory feeds and posts a filtered digest.